A data engineer named Oluwaseun types `claude` on her work laptop and the program quits before she can enter a prompt. A teammate under the same company policy gets in and only sees requests fail until he signs in.

The difference is a leftover API credential. On a machine where administrator policy requires the Claude apps gateway sign-in (the Cloud gateway), Claude Code can exit at startup when the managed settings set `forceLoginMethod` or `forceLoginOrgUUID` and the machine also has one of these:

* an `ANTHROPIC_API_KEY` or `ANTHROPIC_AUTH_TOKEN` variable
* an `apiKeyHelper` setting
* an API key saved by an earlier Claude Console login

Oluwaseun once signed in through the Claude Console, so a saved key is her likely culprit. The startup message ends with steps for removing the credential, and she follows those.